# Help desk transcript: a Compliance page that will not load

**Developer:** I opened the **Compliance** page in the Claude Console to enable the Compliance API and got a page-not-found error. We use the Claude API.

**Platform team:** Two checks apply to that error, and also to a page that loads without a **Compliance API** section. First, do you have the admin role? Setup in the Claude Console requires an organization admin.

**Developer:** Yes, I'm an admin.

**Platform team:** Second, does your Console organization have a parent organization above it?

**Developer:** It does. We're linked under the company's Claude Enterprise parent.

**Platform team:** Has your organization accepted the Enterprise Frontier Safeguards (EFS) and Enterprise Data Controls terms? Accepting them turns the Compliance API on, and a linked Console organization in that position skips the usual setup steps.

**Developer:** We haven't.

**Platform team:** Then the Console offers you nothing to turn on. Ask whoever manages the parent organization to enable it, or contact your account team.

**Developer:** I thought this was self-service.

**Platform team:** Self-service covers Claude Enterprise organizations and eligible standalone Console organizations. On the Enterprise side, setup takes a primary owner or organization owner in claude.ai, or a parent organization owner at admin.claude.com.

**Developer:** A friend has the same error. She is an admin, and her organization has no parent.

**Platform team:** She passes both checks, so her organization might not be eligible for self-service enablement. Her next contact is her account team or Anthropic support.